# Annotated listing: a synchronous Claude stream pipeline in Java, line by line

Streaming methods in the Anthropic Java SDK hand over a response chunk by chunk, so text can reach the screen before the reply is finished. The listing prints that text and also rebuilds the full reply.

```java
AnthropicClient client = AnthropicOkHttpClient.fromEnv();

MessageCreateParams createParams = MessageCreateParams.builder()
    .maxTokens(1024L)
    .addUserMessage("Describe a lighthouse at dawn")
    .model(Model.CLAUDE_OPUS_5_6)
    .build();

MessageAccumulator messageAccumulator = MessageAccumulator.create();          // A

try (StreamResponse<RawMessageStreamEvent> streamResponse =
         client.messages().createStreaming(createParams)) {                   // B
    streamResponse.stream()
        .peek(messageAccumulator::accumulate)                                 // C
        .flatMap(event -> event.contentBlockDelta().stream())                 // D
        .flatMap(deltaEvent -> deltaEvent.delta().text().stream())            // E
        .forEach(textDelta -> IO.print(textDelta.text()));                    // F
}

Message message = messageAccumulator.message();                               // G
```

**A.** `MessageAccumulator` lives in `com.anthropic.helpers`. It keeps a record of streamed events as they are processed.

**B.** `createStreaming` starts the streamed request, and each chunk is a `RawMessageStreamEvent` that can be handled on arrival.

**C.** `Stream.peek()` hands each event to `accumulate`. It sits ahead of the `flatMap` steps, so the accumulator receives every event and not just the ones that carry text.

**D and E.** These steps keep content block delta events and then extract their text deltas, which are the pieces of new text.

**F.** Each piece is printed immediately.

**G.** After the stream has ended, `message()` returns a `Message` similar to what a non-streaming request would have produced.

Code that needs a `BetaMessage` follows this same pattern with `BetaMessageAccumulator`, the SDK's counterpart for accumulating that object type.